**Hyphens or underscores in `content_scan.reason`? I've seen both from the Claude Plugins API.**

Both are real, and the request header decides. The Plugins API left beta on December 14, 2026, and from that date the spelling followed whether a request carried the old `ce-plugins-2026-09-01` beta header:

| Request | Example value |
|---|---|
| With the header | `credential-exposure` |
| Without the header | `credential_exposure` |

SDK and `ant` CLI releases that sent the header got hyphens, even if your own code never set it. Before upgrading either tool, check every place that compares these values. A request without the beta header must also include a valid `anthropic-version` header.